**Decision guide: when to use the what-if-the-steward-built-this skill**

The skill `what-if-the-steward-built-this` comes with What If the Steward Built This, a plugin by Lex from SigmaStudioz in the Claude marketplace. The questions below follow the uses that its listing describes.

**Is the decision about succession or vendor access?** Those are the two kinds of decision the skill is meant for.

**Could the decision leave the team unable to run a critical process itself?** This condition narrows the scope. The listing ties the skill to succession or vendor access decisions that carry this particular risk.

**Is the only person who knows a workflow leaving?** The listing names this situation directly as a time to load the skill.

**Does the team want a verdict?** If so, it can ask to have the Steward take a look. The plugin then gives a plain-verdict review, according to its listing. That review covers the asset with its numbers and states what stays protected and who may touch it. It also includes the team's own past rule, a runbook (a written procedure) that a second person has performed, and a fallback for each single point of failure, meaning each element whose loss would stop the process.

Consider a team whose one expert on a critical workflow has announced a departure. The decision is about succession, and the team could lose the ability to run the workflow itself, so the case fits the skill's stated purpose and the team can request the Steward's review.